Missing a message that should have been escalated and escalating a message that was routine are different errors. If an eval of a Claude-powered triage app reports only the share of cases passed, both errors disappear into the same figure. The dataset should contain labeled positives (escalate) and labeled negatives (do not escalate), and once it does, a lone pass-rate is the wrong summary. Classification tasks like this one are naturally measured with the confusion matrix, which compares true labels with the app's predicted labels.